**Design note: routing Claude Security findings into existing systems**

*Context.* Our organization has enabled Claude Security, a beta feature of Claude Enterprise accounts that continuously scans code for vulnerabilities and reports each one as a finding. We already run a ticketing system, a vulnerability management tool, and a reporting tool. The goal is for findings to be handled beside the rest of the team's work.

*Available mechanisms.* Claude Security connects to outside tools in three ways: webhooks, the Claude Security API, and the Claude Security connector. Each has a separate job in this design.

*Notification path: webhooks.* A webhook pushes data to us. We create it in Claude Security settings, and it sends an event to our systems in real time when there is a new finding. We treat it as the signal that something has arrived.

*Tracking path: the API.* With the API, we pull. Our integration brings findings into the ticketing, vulnerability management, and reporting tools. The API also allows resolving findings from those tools, so triage and status sit alongside everything else we use. This path starts with a personal access token, which is created in Claude Security settings, the same place as the webhooks.

*Remediation path: the connector.* Engineers who fix code in Claude or Claude Code use the connector to open a finding, fix it, and resolve it in one session.

*Decision.* We adopt all three: webhooks announce new findings, the API carries tracking and resolution in our tools, and the connector serves engineers during a fix.